The **Artifacts** permission is a setting on a role in claude.ai that scopes artifacts, the interactive pages Claude Code publishes from a session, to specific roles. It is available on Enterprise plans with role-based access control. To set it, go to **Organization settings > Roles** (claude.ai/admin-settings/roles), edit a role, and set the permission. It works in addition to the organization-wide **Artifacts** toggle under **Organization settings > Artifacts**.